A logistics company has several teams that want to try the same autonomous agent: the data group writes Python, the dashboard group TypeScript, the routing service is in Go, the warehouse software is C#, and an older billing app runs on Ruby. The platform lead wants one install line per team rather than hand-written HTTP clients.

Anthropic publishes an SDK for each of these languages, and installing it is the step before creating a first session with Claude Managed Agents (beta), which runs an agent inside a sandbox. Each team uses its normal package manager:

```bash
# Python
pip install anthropic
# TypeScript
npm install @anthropic-ai/sdk
# Go
go get github.com/anthropics/anthropic-sdk-go/v2
# C#
dotnet add package Anthropic
# Ruby
bundle add anthropic
```

Spelling differs between ecosystems. The npm package is scoped as `@anthropic-ai/sdk`, the Go module path ends in `/v2`, and the C# package name is capitalized as `Anthropic`.